The UK-US Data Bridge and the Swiss-US DPF (Data Privacy Framework) are both listed under cross-border transfers in the Privacy Currency Watch, a reference file in Anthropic's privacy-legal plugin last verified on 2026-05-10. The file dates the UK-US Data Bridge as in force since October 2023 and the Swiss-US DPF as in force since September 2024. It also says that any transfer relying on an adequacy decision calls for checking the EU Commission's current adequacy list.